**I'm scripting the workspace rate limits call for three platforms. Do AWS and Google Cloud each want a different version header?**

One value serves all three. Anthropic's example requests for List Workspace Rate Limits (`GET /v1/organizations/workspaces/{workspace_id}/rate_limits`, a beta Claude API endpoint) send an identical header at `api.anthropic.com`, on Claude Platform on AWS and on Google Cloud (Anthropic managed):

```bash
-H 'anthropic-version: 2026-10-21'
```

The endpoint lists `anthropic-version` as an optional string header. Your script can share that line across platforms and branch on the parts that differ: the base URL, the authentication (an Anthropic API key, AWS SigV4 signing, or a gcloud access token), and the extra `x-amz-security-token` and `anthropic-workspace-id` headers in the AWS request.